# Review comments on a pull request that adds a skill to REVIEW.md

A teammate wants Claude Code's Code Review service to follow an existing skill, so the pull request adds an include line to `REVIEW.md`, the root file of review-only instructions:

```markdown
# Review instructions

@.claude/skills/api-review/SKILL.md
```

The body of that `SKILL.md` says:

```text
Prefer `items[0]` for the first element.
Declare fields as `List<String>`.
Report at most five Nits per review.
```

**Comment on the first two lines.** Code Review rewrites certain characters in an included skill's text before a review reads it. The first rule arrives as ˋitems(0)ˋ, with parentheses where the square brackets were and ˋ in place of each backtick. The second arrives as ˋList< String>ˋ, with an added space. A pipe would turn into ¦, and @alice would be read as @ alice. Since the first rule is about bracket indexing, please spell it out as well: "Read the first element with square-bracket index zero."

**Comment on the third line.** A Nit cap doesn't belong here. Code Review doesn't accept a skill's text as the reason to cap Nits or to exclude findings. Move the line into `REVIEW.md` itself or into a file saved beside it at the repository root.

**Comment on testing.** The review of this pull request won't reflect these edits. Code Review takes `REVIEW.md` from the base branch or the default branch and never from a pull request's own changes. Merge first, then look at the review of a later pull request. Confirm too that the branch `REVIEW.md` is read from is protected, because a skill file is included only in that case.